**Last steps for a mod setting that silently doesn't apply**

You've searched Claude Code's debug log, found no line about the key, and your mod's value still isn't in effect. The remaining suspect is another mod that runs earlier and alters that key. Disable it yourself, or, for a mod your organization deployed, request that from your administrator. Should none of the earlier mods touch the key, fall back to a settings file. The thing to look for in each earlier mod is its own `settings.read` hook.